**I run a small business and can't code. Has anyone like me built something on Anything that they could actually sell?**

One example appears in Anthropic's case study on Anything. Shane, a non-technical founder, used Anything's Claude-powered agent to build PipelinePro, a recruiting ATS (applicant tracking system) and client-intelligence platform. PipelinePro includes Zoho Recruit sync, candidate scoring, AI interview bots and a client portal. At the time of the case study, Shane was already demoing the platform and selling it to customers.